Every cell in the "ward" column of a hospital supply vendor's cost export is blank, although the report clearly returned rows. The script grouped with `group_by[]=tags.claude_project[ward]` and then looked up `ward` in each row, but the tag was created as `Ward`.

The Usage and Cost Analytics API (project tag reports are in beta, header `analytics-usage-cost-2026-08-24`) ignores case in a request's tag keys, which is why the grouping worked. Rows, however, show a key as it's stored. The fix is to read the value with `Ward`, the stored spelling. An Enterprise Admin API key with the `read:project_tags` scope can list the organization's tag keys as they're stored.

Tag values follow the opposite rule, because they are case-sensitive in a report request. A filter for `icu` does not match a stored value of `ICU`.